**What order of triage steps does the INC-2009 fixture in Anthropic's oncall-kit follow?**

INC-2009 is a fictional incident thread used as a test fixture, and its invented responder, Dan Kovac, works a continuous integration (CI) problem in seven steps:

1. He tests a first guess, runner capacity, and drops it because the `runner.available` metric is flat.
2. He scopes the failure rate by pipeline, six hours against yesterday, using `sum(ci.test.failures) by (pipeline)`.
3. He checks the timeline through the releases feed and merges to `ci/` paths in the last two hours.
4. He reads one full failure log, not just the summary.
5. He names the root cause, a skip-filter over-match.
6. He calls for the fix, a revert.
7. He resolves the incident once metrics return to baseline, in a message marked `+18m`.